"Sign in again" is the option in Claude's Personal Finance, a beta for US users on Pro, Max and Ultra plans, that restores access after a bank has ended it. Such a bank is marked "Sign-in expired" or "Claude's access to this bank has ended." Open your linked accounts (three-dot menu, then "Manage linked accounts" on the web and Claude Desktop; the gear icon on iOS and Android), select "Sign in again" on that bank, and enter the same bank login you originally linked. Success is confirmed by "Claude can read [bank] again," and the dashboard is unchanged.